The MongoDB Atlas cookbook for Claude Managed Agents gives its agent a single data engine: one MongoDB cluster, one query language and one `pymongo` connection from Python. That engine replaces the three or four systems that most agent stacks bolt together, which are a vector database, a keyword engine, a graph store and an operational database. The stated reason is that each seam between systems adds another integration, another credential and another place where the agent's view of the world can drift.